**How to deal with your URL when it already appears in Claude outputs**

Suppose that you own a website and one of its URLs is showing up in Claude outputs. Anthropic accepts requests from owners to block access to such a URL, whatever type of content it holds.

1. **Gather proof that you own the URL.** The request must include the information necessary to prove ownership. That proof can be any of these:
   - an ICANN registration
   - a WHOIS lookup result
   - a domain registration payment receipt
   - an SSL certificate
   - use of a domain-specific email address

2. **Email the request to Anthropic.** Ask for access to the URL to be blocked, and include the proof of ownership from the first step.

3. **Consider deleting the material from your site.** Of all the options open to a site owner, taking content off the site is the best one for making sure that it won't appear when Claude searches the web. Removal is suitable for every content type.

4. **Put a password on anything private that has to stay.** Confidential or private files need password protection so that access is limited to authorized users. A password also prevents those files from appearing in Claude outputs that rely on web search, and it too works for all content types. Expect a delay with this measure: content that is already appearing leaves the search results only eventually.

The emailed request depends on action from Anthropic and on your proof of ownership, while removal and password protection are changes that you make on your own site.